Dana, a support operations engineer, is tracing a Claude Tag channel's reply mode data and finds that it refers to the channel under another Slack workspace. She needs identifiers that come from Slack itself so she can say which channel and workspace are meant.

The Anthropic Terraform provider, in public beta, reports them on the `anthropic_beta_claude_tag_slack_channel` resource, which represents a Slack channel set up for Claude Tag. Under `sources.reply_mode.slack_grid_channel` sits a read-only attribute called `slack`, holding Slack's own identifiers for the channel under that other workspace. It has two read-only strings:

- `channel_id` is Slack's identifier for the channel. It starts with `C` or `G`, such as `C0456EFGH`.
- `workspace_id` is Slack's identifier for the workspace the channel is in. It starts with `T`, such as `T0123ABCD`.

Dana therefore reads `sources.reply_mode.slack_grid_channel.slack.channel_id` and `sources.reply_mode.slack_grid_channel.slack.workspace_id`.